**`user.define_outcome` in a session's event list**

`user.define_outcome`, as it appears in the event list of a Managed Agents session (beta, Claude API), is the echo of the input event of the same type that the client sent. Its `description`, which states what the agent should produce, is copied from that input. The echo adds `outcome_id`, an `outc_` ID generated by the server. Later `span.outcome_evaluation_*` events refer to the outcome by this ID, and so does the session's `outcome_evaluations` list. An abridged echo looks like this:

```json
{
  "type": "user.define_outcome",
  "description": "A summary table of open bugs",
  "outcome_id": "outc_..."
}
```